**Which profile source wins when several are present**

With several profile-style credentials on one machine, Claude Code takes only the first it finds. A profile named in `ANTHROPIC_PROFILE` beats the Workload Identity Federation pair `ANTHROPIC_FEDERATION_RULE_ID` plus `ANTHROPIC_ORGANIZATION_ID`, and that pair beats the active profile, meaning the one set by `active_config` in the Anthropic configuration directory or named `default`. All of them lose to a Claude Console API key that `/login` saved, until you run `/logout` to delete that key. Bare mode, Claude Desktop and cloud sessions consult none of the three sources.